**Showing Claude the shape of a test case**

A prompt that asks Claude for synthetic test data includes a skeleton of the expected output: one XML tag for every `{{variable}}` in the template, each holding a bracketed instruction where the value belongs. For a variable named `animal`, the skeleton looks like this:

```
<animal>
[a full, complete, value for the variable "animal". (You do not need to repeat the variable name inside the tags.)]
</animal>
```

Anthropic's Claude Cookbook notebook on synthetic test data (August 16, 2024) calls this the variables block, and its Python function `construct_variables_block(prompt_template)` generates it.